**Publishing pages from Claude Code on Bedrock, Agent Platform, or Foundry**

A team that runs Claude Code through Microsoft Foundry, Amazon Bedrock, or Google Cloud's Agent Platform can't publish session output as a shareable page on claude.ai. Asking for one there leads to an HTML file saved locally or to Claude stating that publishing isn't possible. The feature in question, Claude Code artifacts, works only when the Anthropic API is serving the model.